**How do I subscribe to a Voyage embedding model on AWS Marketplace? Which buttons?**

Start on Voyage AI's model package listing page on AWS Marketplace and select the model you want to deploy. According to the Claude Cookbooks embeddings guide, you then click "Continue to subscribe", which leads to a page titled "Subscribe to this software". The guide asks you to review the details on that page carefully. You click "Accept Offer" if you and your organization agree with the standard End-User License Agreement (EULA), the pricing and the support terms. Subscribing is the first of two steps in the guide's AWS instructions, and deploying the model package comes after it.